**Can I keep two cards on my Claude Max account and pick which one is the main one?**

Yes, if you bought the subscription on the web; this works for Claude Pro, Max, and Ultra. In Settings > Billing, click "Add payment method" to save another card. To choose which saved card is your default payment method, open the three-dot menu (More actions) next to that card and select "Set as default". The default card is the one charged for renewals. Keep in mind that, depending on your account, another saved card may be charged if the default is declined, so remove any card that you don't want used.